**Q: Some people always leave a study early. How does Anthropic's clinical-trial-protocol skill pad enrollment for that?**

It divides the calculated sample size by the share of participants expected to stay. The skill in anthropics/life-sciences has Claude show this formula in protocol Section 9.2, applied per arm:

```
Adjusted N = N / (1 - dropout rate)
Adjusted N per arm = [n_per_arm] / (1 - [dropout]) = [adjusted_n_per_arm]
Total enrollment: [adjusted_n_total]
```

The expected dropout rate is typically 15%, and the protocol supports it by citing similar trials that show dropout rates. The stated rationale is to account for participants lost to follow-up, withdrawals and missing data.